`.apiKey(...)` placed between `AnthropicOkHttpClient.builder()` and `.build()` is the manual way to configure an Anthropic Java SDK client. The method receives the Claude API key as a string, and the finished chain yields an `AnthropicClient`. This route is the alternative to `fromEnv()`, which configures the client from system properties or environment variables. The string shown here is a placeholder for a real key.

```java
import com.anthropic.client.AnthropicClient;
import com.anthropic.client.okhttp.AnthropicOkHttpClient;

AnthropicClient client = AnthropicOkHttpClient.builder()
    .apiKey("my-anthropic-api-key")
    .build();
```